`claude-opus-5-5`, `claude-opus-5`, and `claude-opus-4-8` are the permitted fallback models for Claude Opus 5.6. A fallback model is the one that receives a retry after the safety classifiers of Claude Opus 5.6 decline a Messages API request with `stop_reason: "refusal"`. Developers pick one of two approaches for sending that retry: server-side fallback, which is in beta, or client-side fallback.